A crossword publisher wants clues drafted for 3,000 grid entries by next week. Its internal labels look like `puzzle #212 / 14 across`, and the developer hopes to attach one to each prompt.

Work with a loose deadline suits the Message Batches API, which processes many Messages requests asynchronously. A batch is created by passing a list in the `requests` parameter, and every entry in that list has two parts:

- `params`, an object holding standard Messages API parameters such as `model`, `max_tokens` and `messages`
- `custom_id`, a unique string that identifies the request

The publisher's labels need rewriting first. A `custom_id` must be 1 to 64 characters long and may contain only letters, digits, hyphens and underscores, matching `^[a-zA-Z0-9_-]{1,64}$`. Spaces, `#` and `/` fall outside that pattern, while `puzzle-212_14-across` fits it and stays unique per clue.